**"identifier 'X' is undefined" and "unknown override specifier"**

"identifier 'X' is undefined" and "unknown override specifier" are two error patterns explained in the Zoom plugin's build-errors guide for the Zoom Windows SDK, in Anthropic's knowledge-work-plugins repository. The first signals that the header defining `X` was not included, or that includes are in the wrong order, with an SDK header placed before `<cstdint>`. The second means a type used in a method signature is undefined, which usually traces back to a missing include or a wrong include order.